A fast test of a Zoom Apps SDK integration covers loading, initialization and authorization. Does the app appear inside the Zoom client with no blank panel? Does initializing the SDK succeed and return the capabilities the developer expected? Does OAuth finish, and do API calls then work under the scopes that were granted? These three checks are what the Zoom Apps SDK preflight runbook, in the partner-built Zoom plugin for Claude, calls its Quick Probes.